Code built on the Agent SDK and an interactive Claude Code session can look for `.claude/settings.local.json`, the file of personal project overrides, in different places. Launched below the top of a git repository, Claude Code normally uses the copy at the repository root. One Agent SDK helper takes the file from the starting directory, and that helper is `resolveSettings()`.